Will the prompts have to be thrown away? A civil-engineering firm's developer asks this before hardening the multiagent prototype that reviews its load-calculation library.

The prototype follows Anthropic's orchestration mode example for the Claude API (Python, `claude-opus-5-6`), and four patterns from it move to a production harness unchanged:

- **Mode reminders:** mid-conversation system messages for entry, periodic refresh and exit, on models and platforms that support them.
- **Standing consent:** the orchestration tool's description says to run a workflow for every substantive task, without asking first, while the mode is on.
- **Journaling** of subagent runs.
- **A verification wave:** a second round of subagents tries to refute each result.

Only the execution substrate around these patterns becomes more robust, typically through sandboxed orchestration scripts, a durable journal store and session-wide budget enforcement. The example's unsandboxed bash tool needs sandboxing before anything beyond local experimentation.